Noor wrote a function that fills her weather panel when the forecast data arrives. She put a log line at the top of it, ran the tool in Claude Desktop, and the line never printed, although the tool call is right there in the conversation.

Her panel is an MCP App, an interface that Claude displays for an MCP tool call, and it never connected. An MCP App must call `app.connect()` in vanilla JS, or use `useApp()` in React, to establish communication with Claude Desktop. Until the app is connected, event handlers such as `app.ontoolinput` and `app.ontoolresult` aren't invoked, which explains the silent log line.

Order matters in the fix, because handlers should be registered before connecting. In vanilla JS, Noor assigns `app.ontoolresult` first and then ends her setup with `await app.connect()`.